JuzPost, as presented in the Claude marketplace listing for the JuzPost - Social Media Scheduler plugin, is a "Free social media scheduler with low-cost paid plans." The wording on cost is the listing's own: the scheduler is free, paid plans also exist, and those plans are described as low-cost. The plugin schedules and publishes social media posts from Claude.